For searching, reading, creating and editing notes kept in Wander, the Claude marketplace offers a plugin that can be added to Claude. Those four operations on Wander notes are what the listing names as its purpose. The plugin is called Wander.md, and its marketplace page is at claude.com/marketplace/plugins/wander-md.